**Screenshot resolution as a cause of poor click accuracy**

Resolution is the first setting to check when Claude's computer use tool, which controls a desktop through screenshots, mouse and keyboard, is inaccurate all the time. Consistently poor accuracy most likely means that the resolution is too low. The suggested baseline to try is 1280x720. This diagnosis applies to general inaccuracy; a fixed offset in one direction, near misses on small targets and clicks on the wrong element each have different likely causes.